**Q: I mostly follow early-stage biotech. How many of my companies will get a real brand logo on the S&P Global funding digest slide?**

Expect gaps. The funding-digest skill in S&P Global's plugin (anthropics/financial-services repository) estimates that `simple-icons`, the npm package it uses for brand icons, covers about 43% of typical deal flow companies. The skill rates coverage as strong for major tech brands such as Stripe, Anthropic, Databricks, Snowflake, Discord, Shopify, SpaceX, Mistral AI and Hugging Face. It rates coverage as weaker for niche fintech, biotech or early-stage companies. Any company missing from the package receives a generated logo showing its first initial.